**Runbook: replacing the Claude Desktop ADMX template**

**When to run this.** An ADMX template is the Group Policy file set that lists Claude Desktop's manageable settings. Replace yours when you want a setting that appears only in a new template. Profiles and Group Policy Objects made from an earlier Claude template keep working without the replacement.

**Get the new files.** In Claude Desktop, use the macOS menu bar, or on Windows and Linux the application menu ☰ in the top-left of the sign-in screen. Choose **Help → Troubleshooting → Enable Developer Mode**, then **Developer → Export Configuration Template…**. All checkboxes start selected. Clear the ones you don't need, export, and choose where to save.

The file name depends on the **Format** boxes. **Group Policy template (ADMX)** alone gives `Claude-ADMX.zip`, containing `Claude.admx` and `en-US/Claude.adml`. **Profile Manifest (.plist)** alone gives `com.anthropic.claudefordesktop.plist`. Leaving both selected gives `Claude-Configuration-Templates.zip` with all three files.

**Group Policy central store.** Overwrite `Claude.admx` and `en-US\Claude.adml` with the new copies.

**Intune.** The replacement takes five steps, in this order:

1. Record the values and assignments of every profile that uses the earlier import.
2. Delete those profiles.
3. Delete the earlier import.
4. Import the new files.
5. Create the profiles again.

Microsoft describes the same procedure under "Replace existing ADMX files".

**Warning.** The Intune sequence opens an enforcement gap. Intune does not enforce your Claude settings on a device until the new profiles reach it.